Preparing a deployment involves testing it, planning for failures and watching it after release. For testing, a team conducts thorough staging and runs load tests. For failures, it implements retry logic and sets up error handling and logging. The release itself happens gradually, supported by documentation and training as well as monitoring and alerting. These seven practices are the rollout recommendations of a reference answer in the end-to-end evaluation of Anthropic's Claude Cookbook guide on retrieval augmented generation, published July 2, 2024.